Show notes on a podcast hosting site are drafted by an agent, and producers notice that the live view sometimes begins partway through the work. The PHP code submits the request and only then connects to listen. With Claude Managed Agents, a session's event stream delivers only events that occur after it opens, so anything emitted between those two steps never appears on that stream. The fix is the stream-first pattern: open the stream, and send the `user.message` event second.

```php
$streamingClient = new GuzzleHttp\Client(['stream' => true]);

$stream = $client->beta->sessions->events->streamStream(
    $session->id,
    requestOptions: ['transporter' => $streamingClient],
);
$client->beta->sessions->events->send(
    $session->id,
    events: [[
        'type' => 'user.message',
        'content' => [['type' => 'text', 'text' => 'Write show notes for episode 12']],
    ]],
);
```

Both calls belong to the PHP SDK's `beta` namespace. The streaming Guzzle client is needed for `streamStream()`, because the default buffered client never returns on this open-ended stream.